**Decision guide: shaping a deliverable with Claude Opus 5.5**

This guide draws on Anthropic's recommendations of November 12, 2026 and on its demo involving a hypothetical retailer whose revenue growth had slowed.

**If readers need to explore a finding,** ask for a document with interactive parts. In the demo, Claude Opus 5.5 concluded that the data did not support any of leadership's four theories, although one could not be fully ruled out. Its own explanation, which nobody had raised, was that new stores placed too near existing ones were drawing away their sales, and it supported this with a regression of sales impact against that distance. The doc it then produced combined text, charts, and a slider showing how sales change with the distance between a new and an existing store. A teammate reviewed that doc at the same time.

**If the audience is a board,** the demo offers a pattern. The manager asked Claude to turn the doc into board slides that opened with the answer.

**If the output must follow a house style,** paste the brand or writing guidelines into the request. The alternative is to point Claude to your best existing decks, for example in a Google Drive folder it can reach through a connector (a link to your work files and systems), and ask it to match them. Anthropic says to expect a few rounds before the match is exactly right.

**If a design looks generic,** name what you don't want, such as pill-shaped buttons or a cream background. Anthropic notes that with Opus 5.5 the broad instruction "avoid a generic look" tends to trade one default style for another.